On a geology grad student's laptop sits a little tool server for her rock-sample catalog. A parent program launches it and exchanges messages with it over standard input and output. She would like her Claude API script to reach it by simply naming it in a request.

The feature she has in mind is the MCP connector, a beta capability that links the Messages API to remote Model Context Protocol (MCP) servers. Her server doesn't qualify yet, because local STDIO servers cannot be connected directly. It must be publicly exposed through HTTP, using either the Streamable HTTP or the SSE transport, and the `url` has to begin with `https://`.

After she hosts it that way, the `mcp_servers` entry looks like this, with a matching `mcp_toolset` in `tools`:

```json
{
  "type": "url",
  "url": "https://samples.example.com/sse",
  "name": "rock-catalog"
}
```